# How to rewrite a service account's description with curl

These steps use the Claude API's beta Update Service Account endpoint to change the description of a service account, a named non-human identity in your organization.

**1. Obtain the right credential.** The endpoint requires an OAuth access token carrying the `org:admin` scope. One way to get it is this command:

```bash
ant auth login --scope org:admin
```

A workload identity federation rule is the other way. An Admin API key does not work here.

**2. Identify the account.** The route is `POST /v1/organizations/service_accounts/{service_account_id}`. Put the account's ID string into a shell variable named `SERVICE_ACCOUNT_ID`.

**3. Start from the basic request.**

```bash
curl https://api.anthropic.com/v1/organizations/service_accounts/$SERVICE_ACCOUNT_ID \
    -H 'Content-Type: application/json' \
    -H 'anthropic-version: 2026-10-21' \
    -H "Authorization: Bearer $ANTHROPIC_API_KEY" \
    -d '{}'
```

The variable name `ANTHROPIC_API_KEY` can mislead: the bearer value has to be the `org:admin` OAuth access token from step 1. The `anthropic-version` header is an optional string. The endpoint also accepts an optional `anthropic-beta` header, an array of AnthropicBeta values, which this request does not send.

**4. Fill in the body.** Replace `'{}'` according to the result you want:

- To set new text, send `-d '{"description": "Deploys the staging site"}'`. The string replaces the old description and has a maximum length of 2000.
- To erase the text, send `-d '{"description": null}'`. The field is then stored as an empty string.
- To keep the current text, leave `description` out of the body.